Dollar figures for a finance report need one conversion step when they come from the Claude Code Analytics API: divide by 100. Costs are returned in US cents, so 250 stands for $2.50 and 113 for $1.13. The number is an estimate and applies to one Claude model within a record's `model_breakdown` list. It is stored in `estimated_cost.amount`, and the neighboring field `estimated_cost.currency` never holds anything other than `USD`.